**Plugin upload refused as "too repetitive"**

A Claude Enterprise organization that uploads a plugin bundling a log or data file may get a `400` whose `message` calls the files too repetitive. Deleting or trimming the offending file is the fix. The cause is a ratio: the combined unpacked size of the version's files is over 50 times the size of the archive Anthropic stores for that version, a threshold that Anthropic can change. The content scan of the Plugins API enforces this repetitive-files rule, and the upload returns the `400` while content scanning is on.